**Q: What's the difference between low, medium and high on a Claude Security plugin scan in Claude Code? Are low findings checked less carefully?**

Those three values are the scan effort, which sets how deep a scan goes. They don't change how findings are checked: your findings go through the same independent verification at `low`, `medium`, and `high`.

* `low` is a quick first look. When you scan your codebase, it skips the architecture map.
* `medium` is the default.
* `high` does what `medium` does and adds more hunting for vulnerabilities in the same code.

So a finding reported by a `low` scan has been verified the same way as one from a `high` scan. The levels differ in the depth of the search.